**What to put in the container image, and where the binary lands**

When building an image for the proxy's Kubernetes pod, install Claude Code v2.1.352 or later and leave the proxy's own binary out. That binary arrives at startup, downloaded into the path given by `$XDG_DATA_HOME`. If any folder along that path is writable by another user, as the top folder of an `emptyDir` volume is, it is refused. Both the download and the refusal come from the `run` command of the self-hosted Agent Proxy, a public beta feature of Claude Code.